Lena maintains a script that posts a message whenever an environment's internet access changes. Run against older history, it stopped on a mode value she had never seen.

Her data comes from the Claude Compliance API, where an `environment_updated` activity from `GET /v1/compliance/activities` can contain a `network` entry in its `updates` array. That entry appears when the networking mode, the host allowlist, or the permission for package-manager or MCP server egress changed. The mode before the change is in `previous_value` and the mode afterwards is in `current_value`. Five values are possible: `"limited"`, `"unrestricted"`, `"unspecified"`, `"custom_only"` and `"package_managers_and_custom"`.

The last two are earlier forms of `limited` that may show up on older records, so Lena's script should accept them. It also should not assume the mode differs, because an allowlist or egress change produces the same entry type.